**Q: Lots of our students and staff already signed up for Claude with their campus email. When we enforce single sign-on, does the same thing happen to all of them?**

No. When a university enforces single sign-on (SSO) on its Claude for Education account, existing users whose Free, Pro, or Team accounts use their university email split into two categories. The dividing line is whether they are added to the university's SSO application.

- **Added to the SSO application:** they keep access to their existing accounts.
- **Not added:** the result depends on the "Enforce SSO for Claude.ai" setting. While it is off, they can sign in with "Continue with email." When it is on, they cannot access those accounts.